**Q: Can I see what Claude made of a tool's output, especially when the tool returns very little?**

Yes, a summarized thinking block can show it. On Claude Sonnet 5.5, set `thinking={"type": "adaptive", "display": "summarized"}` in the Claude API request to get a readable summary of the reasoning.

In the Claude Cookbook weather example, a user asked whether to move a Paris dinner indoors, and a mock tool returned only `{'temperature': 65, 'condition': 'Rainy'}`. The thinking block from Claude Sonnet 5.5 noted that the data was sparse, with no forecast details or timing, and planned to be upfront about those limits. The final answer recommended moving the dinner indoors. It also listed what the tool could not provide: an hourly forecast, rain chances, wind, or timing for the evening.